Rosalind maintains a legal research assistant that calls Claude through the API. One morning she noticed that the panel showing the model's reasoning stayed empty for a while and then filled in a single jump. She wanted to know whether her code had broken or whether something had changed upstream.

The explanation was in Anthropic's changelog. An entry dated Dec 21, 2026 announced that thinking summaries, meaning the summaries of Claude's thinking, no longer stream on Claude Opus 5.6 and Claude Sonnet 5.6. The entry is listed under the Engineering department, and the account type it names is API, which is how Rosalind's tool reaches the model. Her assistant ran on Claude Opus 5.6, so a summary appearing all at once matched the announced behavior and was not a fault in her code.